**Annotated code: giving an idle Claude Managed Agents session a Linear MCP server (Python)**

Suppose an agent has finished triaging bugs and now needs to file them in Linear. With the session `idle`, this Python SDK call sets its tools and MCP servers:

```python
client.beta.sessions.update(
    session.id,
    agent={
        "tools": [
            {
                "type": "agent_toolset_20260401",
                "default_config": {"permission_policy": {"type": "auto"}},
                "configs": [
                    {"name": "web_fetch", "enabled": False},
                    {"name": "web_search", "enabled": False},
                ],
            },
            {"type": "mcp_toolset", "mcp_server_name": "linear"},
        ],
        "mcp_servers": [{"type": "url", "name": "linear", "url": "https://mcp.linear.app/sse"}],
    },
)
```

**The first `tools` entry** is written out completely because both arrays are full replacements. `default_config` carries the `auto` permission policy, and `configs` disables `web_fetch` and `web_search`. Omitting them would return the policy to `always_allow` and bring the web tools back. A custom tool in the list must keep its `permission_policy` for the same reason.

**The second `tools` entry** is an `mcp_toolset` whose `mcp_server_name` matches the `name` given in `mcp_servers`.

**What the call leaves alone** is the agent object. The change is a session-local override that creates no agent version and does not propagate back.

**What the call cannot add** is a vault. Vault IDs reference MCP credentials, and `vault_ids` is accepted only when the session is created. The API rejects the SDK's update parameter with "Not yet supported", so any vault that this server relies on has to be attached from the start.